**What `pause_turn` means when using Agent Skills**

*So I gave my custom Skill a big data job through the Claude Messages API, and the response came back with `stop_reason` set to `pause_turn`. Did it fail? Should I start over?*

There's no need to restart. Some Skill operations take more than one request, and `pause_turn` tells you that the API paused a long-running one. To let Claude continue its turn, send the response back unchanged in a subsequent request. In the Python SDK that means appending `{"role": "assistant", "content": response.content}` to your `messages` and calling `client.messages.create` again. Include the response's container ID in the `container` object with your Skills, so that the work resumes in the same code execution environment with its earlier files.